A product that serves people outside your company is treated the same way whether those people can freely prompt Claude or not: it isn't internal use. For companies approved through the Enterprise Frontier Safeguards (beta) application, that means the data retention exemption, which lets Legacy zero data retention organizations use supported Covered Models (models that require data retention), won't reach it. The setting involved is **Customer use**. After the organization behind the product receives it in Finish setup, reversing it isn't in your hands, so settle the product's route earlier.